A new Anthropic engineer has been asked to build an add-on for Claude Code and wants two things on his first day: the place where his colleagues' work is kept, and a model he can follow so that his own layout comes out right.

Both are in the GitHub repository anthropics/claude-plugins-official. Its `/plugins` folder holds the internal plugins, which are developed and maintained by Anthropic team members. Inside it, `/plugins/example-plugin` is the reference implementation that the README tells Anthropic contributors to consult. The folder is separate from `/external_plugins`, which contains earlier third-party plugins and Anthropic's channel plugins. He should also know that every folder in `/plugins` is checked on each pull request, whether or not the marketplace's listing file, `marketplace.json`, lists it, so a new folder he adds there falls under those checks.